The expiration setting on a Claude Developer API key offers four presets: 3 hours, 1 day, 7 days, and 30 days. You can also enter a custom date and time. The choice is made on the API keys page of the Claude Console (`platform.claude.com/keys/api-keys`) as the key is created, and it can't be edited later. Where the organization has a maximum expiration policy, the Console holds both the presets and custom dates to that maximum.